**Q: I came across an Airtable listing in the Claude marketplace. What is it for?**

That is the Airtable connector, listed in the Claude marketplace on claude.com under the tagline "Bring your structured data to Claude". Its purpose, as the listing describes it, is to bring operational data and context from Airtable into the flow of your Claude conversations. If your team keeps its working records in Airtable, the connector lets that information become part of what you discuss with Claude. The listing also calls it "Airtable for Claude", and the page carries an "Add to Claude" button that opens in a new tab.